Taking over a refused turn is the Resumable Messages mechanism (Claude API, beta header `resumption-2026-10-08`) that lets a second model continue after the first one stops with `refusal`. It happens either through a retry that carries the resumption token to another model or through server-side fallback. In both cases the second model gets a limited view of the refused output: a piece of text reaches it only if a tool result comes after that text. Text that no tool result follows isn't visible to the second model.